**`RequestLocalRecordingStatus`**

`RequestLocalRecordingStatus` is the Zoom Meeting SDK enum that reports how a request for local recording permission turned out. According to the Windows local-recording guide in the partner-built Zoom plugin (Anthropic's knowledge-work-plugins repository), it has four values: one for an approved request, one for a denied request, one for a request that timed out, and one for no status.

```cpp
enum RequestLocalRecordingStatus {
    LocalRecordingRequestStatus_Granted,   // Request approved
    LocalRecordingRequestStatus_Denied,    // Request denied
    LocalRecordingRequestStatus_Timeout,   // Request timed out
    LocalRecordingRequestStatus_None       // No status
};
```